Before letting Claude browse for his marketing agency's staff, owner Andre tries to decide between the desktop app's own browser and the staff's regular Chrome. He has started a comparison chart, assuming that one of them must come with stronger safeguards.

On that point, the two options in Claude Cowork match. The built-in browser in the Claude Desktop app and the Claude in Chrome extension run the same safety layers: a blocklist for high-risk sites, and safety checks on every action. Andre should also know what those checks involve. The automated checks can see the latest screenshot, and Anthropic can keep a copy of that screenshot in its record of the check. This holds for either browser. As a Team or Enterprise owner, he can enable one, both, or neither, and choose on other grounds, such as what each needs installed.